# Troubleshooting: adding an RBAC Group member fails

**Symptom.** A call to the Claude API endpoint `POST /v1/organizations/rbac_groups/{rbac_group_id}/members` (Add RBAC Group Member) does not add the User to the group.

**First check: the organization.** The RBAC Groups API is available to Claude Enterprise organizations only, and this endpoint belongs to it.

**Second check: where the group came from.** Groups provisioned by an identity provider carry the source type `"scim"`. Their membership cannot be modified via the API, so changing headers or resending the body will not get a User into one through this endpoint.

**Third check: the error code.** The endpoint has its own errors, each identified by a code in the response body at `error.details.error_code`. Three are listed:

| Value of `error.details.error_code` | HTTP status |
|---|---|
| `rbac_group_grants_owner_access` | 400 |
| `rbac_group_owner_access_unconfirmed` | 400 |
| `sandbox_egress_restricted` | 403 |

The status alone does not separate the first two, since both arrive as HTTP 400. Read the code from the body to learn which one occurred.

**If none of the three codes appears.** Any method of the Claude API can also return the general HTTP errors, and Add RBAC Group Member is no exception. The three codes in the table are therefore not the complete set of ways that the call can fail. Keep the HTTP status and the full response body from the failed request, and look at them as a general HTTP error instead of forcing them into one of the endpoint-specific cases.